The Clinical Trial Protocol skill in anthropics/healthcare runs a workflow of six steps, numbered from 0 to 5. Step 0 is Initialize, step 1 is Research, step 2 is Foundation, step 3 is Intervention, step 4 is Operations and step 5 is Concatenate. Each step has its own output file, and the last one yields the combined preliminary protocol.